For describing printed circuit board (PCB) schematics and for automating work on top of KiCad, Diode Computers develops and maintains two related pieces of tooling. The schematics are described in a domain-specific language built on top of Starlark, and that language is called Zener. The KiCad automations come from a tool that uses Zener, and its name is pcb.